**Text files that can execute or pre-approve**

Before Claude receives the text of a skill or command, Claude Code can run a shell command written below its frontmatter, and it does so where the member's session runs, perhaps on the member's own computer. Text that becomes such a command through an argument or plugin option is treated the same way. Pre-approving tools with `allowed-tools` in any Markdown file's frontmatter also matters, except for an empty value or one confined to `AskUserQuestion`, `TodoWrite` and `ToolSearch`. For either reason, the Claude Enterprise Plugins API marks a non-`remote` plugin version as `reach: privileged`.